Deduplicating after a reconnect requires the ID of every past event in the Claude Managed Agents session. In the Go SDK that takes one loop with three iterator methods: `Next()` to advance, `Current()` to read the event whose `ID` is saved in a map, and `Err()` afterwards to catch a failure. The iterator handles pagination itself and comes from `client.Beta.Sessions.Events.ListAutoPaging`, called with the session ID and `anthropic.BetaSessionEventListParams{}` while the live stream is already open.

```go
history := client.Beta.Sessions.Events.ListAutoPaging(ctx, session.ID, anthropic.BetaSessionEventListParams{})
seenEventIDs := map[string]struct{}{}
for history.Next() {
    id := history.Current().ID
    seenEventIDs[id] = struct{}{}
}
if err := history.Err(); err != nil {
    panic(err)
}
```